**I'm the CFO at a venture fund and our books are in Ceviche. Am I right that connecting Claude means I can just type a question and get real numbers back?**

Yes, that is how Ceviche describes it. Ceviche MCP, the connection offered through the Ceviche plugin in the Claude marketplace, gives Claude read-only access to your team's books in Ceviche. According to Ceviche's listing, a CFO or finance lead can then ask questions in plain language and get answers with exact numbers and links back to the records. Those links let you open the underlying records in Ceviche and check an answer against them. Because the access is read-only, asking questions leaves the books as they were.